**Can I change how /design-handoff works?**

*I figured plugin skills in Claude Cowork were fixed. /design-handoff doesn't know our naming or our test data, so do I have to re-explain it every time?*

You don't. The Design plugin's /design-handoff skill is a generic starting point, and Claude Cowork can write your version of it. Wait until you have a build you'd actually put in front of a participant, then send:

```
Make what we've done in this task so far into a skill, or edit the /design-handoff skill with my feedback.
```

Layer in your component naming, data fixtures, interaction conventions and the wrapper page your prototypes always sit in. After a few minutes of conversation, the skill runs with your standards from then on.